**Q: I'm new to this. Is there a way for Claude Code to find plugins or skills on claude.ai and recommend some? We run it through a third-party provider, if that matters.**

It does matter: these tools are not available on third-party providers. Claude Code has four of them:

- `SearchPlugins` searches your claude.ai plugin catalog.
- `SearchSkills` searches claude.ai skills.
- `SuggestPluginInstall` displays a card of suggested plugins that you can add.
- `SuggestSkills` displays a card of claude.ai skills that you can add.

All four appear in the same sessions as `ListPlugins`, the tool that lists the plugins enabled for your claude.ai account. That means they need a cloud session or the desktop app, and your third-party provider setup won't have them.